In your code, the call that creates an end customer's user profile belongs in the sign-up flow and not in the handler for that customer's first request to Claude. The profile's ID is what attributes requests to the customer, and the early creation gives the profile time to arrive. The platform behind this advice is Claude Models on Google Cloud (Google managed), where a new user profile can take a minute or longer to get there.